Interleaved thinking is eligible for zero data retention on Claude Platform, with one qualification: restrictions apply to Covered Models. The feature itself is the reasoning that Claude does between tool calls, after a tool returns and before the next call or the answer. The endpoint to which this data handling status applies is `/v1/messages`.